**`predefined_agents` in an agent update**

`predefined_agents`, the list of existing agents under `workflows` or `subagents`, is replaced as a whole when an update sends it. This holds for Claude Managed Agents (beta) updates that keep the `multiagent_20261001` type, which isn't available on Amazon Bedrock. After the update below, the stored list has exactly one entry:

```json
{
  "multiagent": {
    "type": "multiagent_20261001",
    "subagents": {
      "type": "enabled",
      "predefined_agents": [{ "type": "agent", "id": "agent_01J8XkN5uT3vHpLqRfWdY2" }]
    }
  }
}
```

Every object sent needs its `type`. A setting whose `type` differs from the stored one replaces it, and its unsent fields take defaults.